Mei runs the internal tools for a small biotech consultancy. She has a working Python search function and a Claude API key, and she has spent an afternoon drafting instructions that explain to Claude how to ask for a search. She would rather start from something ready-made.

In the Claude Cookbook tutorial "Claude RAG agents with LangChain v1" (March 14, 2024, `langchain` 0.1.11), a LangChain XML agent, the type in which tool calls are written in XML tags, needs three ingredients: a prompt, an LLM and a list of tools. The prompt does not have to be handwritten, because LangChain hub offers a prebuilt one for conversational XML agents:

```python
from langchain import hub

prompt = hub.pull("hwchase17/xml-agent-convo")
```

The tutorial installs `langchainhub==0.1.15` among its prerequisites. With the prompt downloaded, Mei still supplies the LLM (the tutorial uses `claude-opus-5-5`) and her tools list.